Before a budget meeting, a sales director needs to tell her finance lead what another company gained from putting Claude into its outreach workflow. Anthropic's case study on Clay, a platform for revenue operations and growth teams, lists three results. The first was hundreds of hours saved with automated data collection. The second was improved performance in generating copy and creative messaging. The third was increased user satisfaction and engagement. Only the first comes with a quantity, so she can cite "hundreds of hours" as the case study's figure and present the other two as reported improvements at Clay.